**New here. When someone deletes a chat in claude.ai, what happens to everything inside it on the Compliance API side?**

Usually it goes with the chat. That covers the files attached to it, the files generated by tools in it, and its artifacts. Some exceptions exist where content remains after a delete, so treat this as the typical outcome and not a guarantee.

The chat is the part that stays visible. The Compliance API keeps listing it, with `deleted_at` populated and without message content. Requests for the IDs of its deleted files or artifact versions return 404 `not_found_error`, so expect a listed chat whose content IDs no longer resolve.